A nightly export job for a legal-research startup copies every Claude Managed Agents session record into a reporting database, using raw HTTP. The developer ends the loop by making one more request and checking whether it comes back empty.

That extra request is unnecessary. In a list response from Claude Managed Agents (beta, header `anthropic-beta: managed-agents-2026-04-01`), the field `next_page` holds the cursor, an opaque marker for the following page of results. When there are no more results, `next_page` is `null`. The field therefore supplies both the way forward and the stop signal on endpoints that use the `page`/`next_page` scheme, which is most Managed Agents list endpoints.

The export loop reads `next_page` after each response. If it holds a value, the job sends that value as the `page` query parameter and continues. If it is `null`, the job has seen the last page and finishes.